# Strings and byte buffers across the C++/CLI boundary, compared by direction

Patterns 5 and 6 of the UI Integration Guide for Zoom Video SDK Windows, a file in the Zoom plugin of anthropics/knowledge-work-plugins, convert text and binary data between managed .NET types and native C++ types. In the samples, `m_pNative` points to the wrapped native object.

## Managed to native

A `String^` is converted into a standard-library string with `marshal_as`, available after `#include <msclr\marshal_cppstd.h>`, and the result goes to native code through `.c_str()`. The target can be `std::wstring` or `std::string`; the guide labels the second one UTF-8.

```cpp
std::wstring nativeName = msclr::interop::marshal_as<std::wstring>(name);
m_pNative->setName(nativeName.c_str());
```

An `array<Byte>^` is pinned instead, so that the garbage collector can't move it while native code uses the pointer. A null or empty array causes an early return, and the pin is released automatically when `pinned` leaves scope.

```cpp
if (data == nullptr || data->Length == 0) return;
pin_ptr<Byte> pinned = &data[0];
unsigned char* nativePtr = pinned;
m_pNative->sendData(nativePtr, data->Length);
```

## Native to managed

Both kinds of data end up in a new object allocated with `gcnew`. A `wchar_t*` needs only `gcnew String(name)`, while a UTF-8 `char*` needs an offset, a length and an encoding. Either way, a null native pointer yields `nullptr`.

```cpp
return name ? gcnew String(name, 0, strlen(name), System::Text::Encoding::UTF8) : nullptr;
```

Bytes are copied into a fresh array with `Marshal::Copy`, after a check that returns `nullptr` for a null buffer or a length of zero or less. The guide notes that the SDK may require the native buffer to be freed afterward.

```cpp
if (!buffer || length <= 0) return nullptr;
array<Byte>^ result = gcnew array<Byte>(length);
Marshal::Copy(IntPtr(buffer), result, 0, length);
m_pNative->freeBuffer(buffer);
return result;
```